A **Runs code** marker on a plugin package in Claude for Government triggers a trust confirmation: the administrator must confirm that they trust the package before it is added. The marker means that the plugin can run code on a member's machine. When the upload is a marketplace archive, which holds several plugins, a single confirmation covers all marked plugins in that batch. Responsibility for distributed plugins rests with the administrator, who should read the contents of every plugin before uploading it, including plugins that carry no marker.